A bakery owner gets several online reviews a week and wants help answering them, but she worries that an assistant might publish something under her shop's name before she has seen it.

Anthropic's Small Business plugin, kept in the GitHub repository anthropics/knowledge-work-plugins, addresses this in its review-reputation skill. The skill's reference file, `small-business/skills/review-reputation/reference/response-patterns.md`, opens with the rule: "Every response is drafted for approval and posted only after the owner reads it." The reason follows directly: "A public response cannot be taken back."

In practice, the skill has Claude write a draft reply and present it to the baker. Nothing is posted until she has read it. This matches the plugin's general design, in which every skill pauses before taking action and nothing sends, posts, or gets paid without the owner's say-so.